Switching a subtitle-translation agent from `claude-opus-5-6` to `claude-sonnet-5` looked like a one-line edit at a film distributor. After the edit, the self-hosted Claude Managed Agents server refuses the model, although the company's model gateway serves it.

The cause is in `inference.gateway.model_map`. Under the `gateway` provider, this setting maps each model ID that an agent can name to the ID that the gateway expects, and the server refuses a model that has no entry. The distributor's map listed only the first model. Adding the second line solves it:

```yaml
inference:
  gateway:
    url: "https://llm-gateway.example.com/v1/model/{model}/invoke"
    format: bedrock-invoke
    model_map:
      claude-opus-5-6: "us.anthropic.claude-opus-5-6"
      claude-sonnet-5: "us.anthropic.claude-sonnet-5"
```

The left side is the Claude API ID from the agent definition, and the right side is the gateway's ID. Quote every value in the map, and restart the servers after changing the settings.